Either a question or a document is enough to start a legal matter from Claude. From there, a user can upload contracts and other documents securely, check the review status of all their matters, write to their attorney in the thread attached to a matter, and download versions that have been reviewed and released. These functions belong to the General Legal connector, offered by the law firm General Legal.